**`ANTHROPIC_BEDROCK_REGION_PREFIX` and `modelOverrides` on Amazon Bedrock**

`ANTHROPIC_BEDROCK_REGION_PREFIX=global` moves all models to global profiles when Claude Code runs on Amazon Bedrock:

```
ANTHROPIC_BEDROCK_REGION_PREFIX=global
```

It matters because Claude Code 2.1.354 kept Bedrock on an older Opus and Sonnet in the EU, Japan and Australia while those regions have no 5.6 profile. `modelOverrides` works the other way. A full model ID such as `claude-opus-5-6` can go to the `global.` profile if the region has none, and mapping the ID to a regional profile in `modelOverrides` keeps it in the region.